Omar runs a hosted Model Context Protocol (MCP) server for warehouse inventory. New customers copy the URL and headers from a wiki page, and clients have no way to find the server on their own.

An MCP Server Card fits. Introduced as an optional extension by SEP-2127 (created 2026-01-21), it is a static metadata document describing a remote MCP server, so that clients can discover it and connect without knowing beforehand that it exists. Omar's card holds three groups of data:

- Identity: `name`, `version` and `description`, plus optional `title`, `icons`, `repository` and `websiteUrl`.
- Remote transport endpoints: URLs, headers, variable templates and supported protocol versions.
- Optional namespaced `_meta` data for non-standard metadata.

The card does not list tools, resources or prompts. Omar takes the precise field set from the schema in the `experimental-ext-server-card` repository.